**Where to split a turn before resending it**

To rebuild history after one model refused mid-stream and another finished the answer, first find the final handover marker in the assistant turn. Everything after it goes back untouched; everything ahead of it is sorted by type. In plain Python on response content dictionaries:

```python
last = max(i for i, b in enumerate(content) if b["type"] == "fallback")
before, after = content[:last], content[last:]
```

Only `before` needs filtering, and that matters only after a refusal partway through a stream. The marker is the last `fallback` block of the Claude API's server-side fallback beta.